`adaptive` and `enabled` are the two `type` values that divide the Claude API's `thinking` parameter by model generation. Opus 4.6 and later, Sonnet 4.6 and later, Fable and Mythos 5/5.1/5.2 use the adaptive form. Models older than those use the enabled form, which carries a `budget_tokens` number. In the Anthropic Python SDK:

```python
# Opus 4.6+, Sonnet 4.6+, Fable, Mythos 5/5.1/5.2
thinking={"type": "adaptive"}

# Older models (N is the token budget)
thinking={"type": "enabled", "budget_tokens": N}
```

Sending `budget_tokens` to Claude Opus 5.5, Claude Opus 5.6 or Claude Sonnet 5.6 returns a 400 error.